Two developers of a language-practice app talk past each other in a chat thread. One asks what safety testing stands behind Claude Opus 5.5. The other replies with a link to the instructions the model runs under on claude.ai, assuming from the similar names that both are one document.

Anthropic publishes two separate things for Claude Opus 5.5, and they answer different questions.

The system prompt page shows the prompt that Claude Opus 5.5 uses on claude.ai and the Claude apps. It sits in the Claude Platform release notes:
https://platform.claude.com/docs/en/release-notes/system-prompts/claude-opus-5-5

The system card covers the safety evaluations and deployment decisions for Claude Opus 5.5. It is on Anthropic's website:
https://www.anthropic.com/claude-opus-5-5-system-card

The first developer asked about safety testing, so the system card is the right reply. The system prompt page would have suited a question about what claude.ai tells the model.